An analyst preparing a briefing wants to know what changed for a hosting business after it added an AI builder. Anthropic's case study on Hostinger lists the results of Hostinger Horizons, the website and app builder it launched with Claude. Web creation went from a days-long technical challenge to a conversational process that takes minutes. Early-stage user churn, meaning new users leaving before they launch, shrank as the steep learning curve went away. Hostinger's addressable market, the pool of people it can sell to, expanded to include ambitious creators who previously couldn't navigate traditional website builders. The case study also says less-technical users can now build custom applications and online stores through natural language prompts. The analyst should attribute all of these outcomes to the case study.